**The blocking `GetMessage()` pattern**

`GetMessage()` drives the blocking pattern that the Windows message loop guide in the Zoom plugin for Claude gives for a Zoom Windows SDK app's main application loop. After the SDK is initialized, authenticated and joined to a meeting, the loop retrieves each message, breaks on `WM_QUIT`, and otherwise translates and dispatches it. `CleanUPSDK()` runs once the loop has ended.

```cpp
MSG msg;
while (GetMessage(&msg, nullptr, 0, 0)) {
    if (msg.message == WM_QUIT) {
        break;
    }
    TranslateMessage(&msg);
    DispatchMessage(&msg);
}

CleanUPSDK();
return 0;
```